**Q: How do I detect a refusal in the Python Agent SDK, and where's the text?**

Look at the final `ResultMessage` from `claude-agent-sdk`. A refusal arrives as the combination `subtype="success"`, `is_error=True` and `stop_reason="refusal"`, which means the model declined to respond. It doesn't get an `error_*` subtype, so code that checks only `subtype` will miss it.

Read the refusal text from `result`. That field can be empty, and in that case the text is in the `AssistantMessage` (the assistant's response message with content blocks) that came before the result. Keep a reference to the most recent `AssistantMessage` while you iterate so you have the fallback.

```python
def is_refusal(message):  # message is a ResultMessage
    return (
        message.subtype == "success"
        and message.is_error
        and message.stop_reason == "refusal"
    )
```